`MessageCreateParams` from `com.anthropic.models.beta.messages` carries the tools as well as the model, token limit and user message for the Java tool runner, the Claude API SDK's beta helper that executes tool calls. Passing the built parameters to `client.beta().messages().toolRunner(...)` returns a `BetaToolRunner`, and a for-each loop reads its `BetaMessage` objects. `Model` is imported from `com.anthropic.models.messages`. Here `getWeather` and `calculateSum` are `BetaRunnableTool` objects created earlier.

```java
import com.anthropic.helpers.BetaToolRunner;
import com.anthropic.models.beta.messages.BetaMessage;
import com.anthropic.models.beta.messages.MessageCreateParams;
import com.anthropic.models.messages.Model;

BetaToolRunner runner = client.beta()
    .messages()
    .toolRunner(MessageCreateParams.builder()
        .model(Model.CLAUDE_OPUS_5_6)
        .maxTokens(1024)
        .addUserMessage("What's the weather like in Paris? Also, what's 15 + 27?")
        .addTool(getWeather)
        .addTool(calculateSum)
        .build());

for (BetaMessage message : runner) {
    IO.println(message);
}
```